"How much of our usage comes from terminals, and how much from VS Code or Slack?" Daniel, a developer-tools lead, has to answer that for a planning meeting, and his charts lump everything together.

Claude Code's OpenTelemetry attribute `app.entrypoint` shows how a session was launched. It is off by default, so he turns it on:

```bash
export OTEL_METRICS_INCLUDE_ENTRYPOINT=true
```

Metrics and events then carry values such as `cli`, `sdk-cli`, `sdk-ts`, `sdk-py` and `claude-vscode`. Claude Desktop Code tab sessions outside the cloud report `claude-desktop`, and the same sessions on a third-party deployment report `claude-desktop-3p`. Claude Tag sessions report `claude-in-slack`. Cloud session values include `remote`, plus `remote_desktop` and `remote_mobile` for sessions started from Claude Desktop or the mobile app. Daniel groups his chart by this attribute to get the breakdown.